Webhooks, self-hosted sandboxes, and multiagent orchestration for Claude Managed Agents all reached Claude Platform on AWS on May 29, 2026. That platform authenticates through IAM, and the release came with new IAM actions. An administrator setting up permissions for it also had a managed policy to review, which was named `AnthropicSelfHostedEnvironmentAccess`.